`values.yaml` for the Claude Enterprise MCP tunnel Helm chart holds the forward proxy's address twice, once for the setup component and once for the tunnel client. Merge these values in and reuse keys that already exist, such as `tunnel`:

```yaml
setup:
  extraEnv:
    - {name: HTTPS_PROXY, value: "http://proxy.example.corp:3128"}
tunnel:
  client:
    extraEnv:
      - {name: HTTPS_PROXY, value: "http://proxy.example.corp:3128"}
```

The pod spec and the Helm history store the address, so leave credentials out of it. If the proxy requires credentials, prefer a rule that lets the stack through without them.